# Troubleshooting: answers cut off after switching to adaptive thinking

**What you see.** A Python job on the Claude API used to run extended thinking, a manual thinking budget, on Claude Opus 4.6 with `thinking={"type": "enabled", "budget_tokens": 10000}` and `max_tokens=16000`. It now uses adaptive thinking, where Claude determines how much to think, on Claude Opus 5.6:

```python
client = anthropic.Anthropic()

client.messages.create(
    model="claude-opus-5-6",
    max_tokens=16000,
    thinking={"type": "adaptive"},
    output_config={"effort": "high"},
    messages=[{"role": "user", "content": "..."}],
)
```

Some responses end mid-answer with `stop_reason: "max_tokens"`.

**Why it happens.** The request shape is correct. `max_tokens` caps total output, thinking and response text combined, and on these inputs the two together reached 16000. Effort guides thinking depth but does not guarantee a token count.

**Fix A: raise the limit.** Increase `max_tokens` until thinking and the visible answer both fit.

**Fix B: lower the effort.** `output_config.effort` controls thinking depth, and a lower level reduces thinking. The `"high"` in this call is only an example value, so it may not be the right one for your workload.

**What to avoid.** Do not restore `budget_tokens` to rein in thinking, because Claude 4.7 and later models, including Claude Opus 5.6, get a 400 error for it. Do not try to work out which level "equals" 10000 tokens either. Pick a starting point from the recommended effort levels, run your own evaluations at several levels, and keep the one whose results you prefer.